**Q: Where does the bid comparison get saved?**

The `supplier-quote-request` skill in Claude for Manufacturing saves it here:

```
sourcing-output/bid-comparison.html
```

It is an internal page in house style. There is one file, saved over the last run's, and its title carries the event reference. The skill also has Claude name that path in the reply, so the buyer knows where to look. When there is no way to write a file, the fallback is to print the whole comparison in the reply, in the same order the page uses, starting with the provisional recommendation.